**Q: We retired a project and I want to switch off its Claude API key and relabel it so teammates know not to look for it. Are there separate rename and disable methods in the Python SDK?**

One method covers both. In the Claude Admin API, `client.organization.api_keys.update` takes the key's ID, which starts with `apikey_`. Setting `status="inactive"` deactivates the key, and `name` renames it:

```python
import anthropic

client = anthropic.Anthropic()

api_key = client.organization.api_keys.update(
    "apikey_01Rj2N8SVvo6BePZj99NhmiT", status="inactive", name="New Key Name"
)

print(f"id: {api_key.id}")
print(f"name: {api_key.name}")
print(f"status: {api_key.status}")
```

The returned key shows its `id`, `name`, and `status`. If you don't have the ID, find it with `client.organization.api_keys.list`.